**A key for a backend job that ends when its account is archived**

Consider a nightly job that calls the Claude API and should run with the permissions of a service account. The credential for it stays tied to that account and stops working as soon as the account is archived. The Claude Console added this option on August 27, 2026, under the name service account key.